**Claude Haiku 4.5: profile of a legacy model**

Anthropic released Claude Haiku 4.5 on October 15, 2025. Its lifecycle status is "Active (legacy)": the model can still be called, but it is no longer the current member of the Haiku family. That position belongs to Claude Haiku 5.5, and developers who use Haiku 4.5 should consider migrating to it. Retirement of Haiku 4.5 will come not sooner than October 15, 2026.

The model reads text and images and writes text. Its context window is 200K tokens, which is roughly 150k words. Through the synchronous Messages API, its output is limited to 64K tokens.

Two dates describe what Claude Haiku 4.5 learned. The training data cutoff is July 2025. The reliable knowledge cutoff, meaning the date through which a model's knowledge is most extensive and reliable, is earlier: February 2025. When judging how dependable the model's knowledge of a period is, February 2025 is the date to use.

On the Claude API, two strings reach this model. The model ID `claude-haiku-4-5-20251001` is a pinned snapshot. The shorter `claude-haiku-4-5` is a convenience alias, and it resolves to that same snapshot.

Base pricing is quoted per million tokens (MTok): $1 for input and $5 for output. Requests sent through the Batch API receive a 50% discount on both directions.